Counting attested controls by testing for a non-null value gives unreliable numbers with the Security posture endpoint of Claude Platform's Compliance API. The count can run high, because the response includes attestations that are not in effect. It can also miss some: controls with the status `descriptive`, `not_applicable` or `not_evaluated` always show `null`, other cases do as well, and a `null` is no proof that nobody attested. Both cautions apply to the `attestation` field on each entry in `controls`.